Project channels at a translation agency each need a client-specific note for Claude, and the developer has been prepending the agency's house rules to every note by hand. Now the house rules reach Claude twice.

In the Claude Tag API (beta, Claude Enterprise organizations only), a channel's `instructions` add to broader instructions and don't replace them. Text from the organization's Slack defaults, the workspace and the channel is joined broadest first, with a blank line between levels. Claude reads this standing guidance in every session.

Suppose the defaults say "Keep brand names untranslated.", the workspace says "Use British spelling." and the channel says "This client prefers a formal register." The instructions that apply are:

```text
Keep brand names untranslated.

Use British spelling.

This client prefers a formal register.
```

Each channel should store only its own client note and leave the house rules at the broader level.